**Allow bypass permissions mode** is a toggle in the Claude desktop app's settings. On Pro, Max, and Ultra plans, it must be on before Bypass permissions can be used in the Code tab. Team and Enterprise plans work differently: organization policy controls the mode instead of this toggle. Bypass permissions (`bypassPermissions`) lets Claude run everything without asking, with a few exceptions, and is intended for isolated containers and VMs only.